**Is it harmful to send the same agent update twice? I'm worried about cluttering the version history with duplicates.**

A repeat won't add a duplicate. Claude Managed Agents (beta) applies no-op detection: when an update yields no change compared with the agent's current version, the API creates no new version and returns the existing one. New versions appear only when the configuration differs. One caution concerns the optional `version` field. If you supply it, it has to match the agent's current version, or the request returns a 409 even when your fields already equal the stored values. So if the first update created a new version, a repeat carrying the old `version` fails; reread the agent and retry.